**Q: A teammate sent me a plugin name and its marketplace. Can I type an install command in the Claude Code extension for VS Code?**

You can. Claude Code 2.1.353 (December 18, 2026) added two forms of the command to the VS Code extension:

```text
/plugin install <plugin>@<marketplace>
/plugin install <plugin> --marketplace <source>
```

The first joins the plugin and marketplace names with `@`, which fits what your teammate sent. The second gives the marketplace's source after the `--marketplace` flag. Both forms open that plugin's install step, so you continue the installation from there. Replace the parts in angle brackets with your own values.